There is a bounded range in which guidance from a second model is worth its cost in a Claude app. The upper limit is the lead model's tier: the executor, the model performing the work, must sit below it and be genuinely weak. The lower limit is a floor, beneath which the payoff does not extend. A developer running an eval-driven cost-reduction search can treat an executor in that range as grounds for a task-shape preflight of the advisor topology.